**My November rows summed exactly to the total. After what date can I treat them as final?**

No fixed date makes a month final. In Usage and Cost Analytics API reports by project and project tag (a label such as `cost_code` on a claude.ai project), a past month's total for a project or a tag value can still change. Rows that add up to the ungrouped total don't rule that out.

Build this into your chargeback process: save the report for each month when you pull it, request that same month again later, and compare the two sets of rows to see whether anything changed. These reports are in beta and available only to Claude Enterprise organizations with access to project tags.